**SEP-2106 compatibility matrix: new clients**

The compatibility matrix in SEP-2106, the Model Context Protocol (MCP) proposal created 2026-01-06 that relaxes tool schemas toward JSON Schema 2020-12, rates a new (post-SEP) client as fully compatible with both kinds of server. It works with a new server, and it works with an old (pre-SEP) server because existing object-only schemas remain valid. The matrix marks the pairing of an old client with an old server as unchanged. SEP-2106 has Final status and is a historical record; the current MCP specification is authoritative.